Amara administers agents for a consulting agency and has been tracking each client's logins in a loose configuration file. She wants a proper container per client that her TypeScript scripts can make, inspect, change and retire.

Beta Managed Agents provides vaults, under which credentials are kept. The Anthropic TypeScript SDK manages them through `client.beta.vaults`:

```ts
client.beta.vaults.create({ ...params });            // POST /v1/vaults
client.beta.vaults.list({ ...params });              // GET /v1/vaults
client.beta.vaults.retrieve(vaultID, { ...params }); // GET /v1/vaults/{vault_id}
client.beta.vaults.update(vaultID, { ...params });   // POST /v1/vaults/{vault_id}
client.beta.vaults.delete(vaultID, { ...params });   // DELETE /v1/vaults/{vault_id}
client.beta.vaults.archive(vaultID, { ...params });  // POST /v1/vaults/{vault_id}/archive
```

`create`, `retrieve`, `update` and `archive` return `BetaManagedAgentsVault`. `list` returns `BetaManagedAgentsVaultsPageCursor`, and `delete` returns `BetaManagedAgentsDeletedVault`. Vaults offer both `archive` and `delete` as distinct calls, so Amara picks one of them when a client engagement ends.